While Claude was drawing up a plan for a database migration, a site reliability engineer noticed shell commands running without the prompt she was used to. Her team used Opus 4.6 through Bedrock in Claude Desktop.

Claude Desktop v6.28899.2 (2026-11-19) changed Plan mode in third-party deployments, on Opus 4.6 and Sonnet 4.6 with Bedrock, Vertex AI, Foundry or a Claude apps gateway. Auto mode's safety check now decided on shell commands instead of asking the person. Claude can enter Plan mode by itself, so the engineer could meet this behavior without having chosen the mode.

To keep the prompts, her administrator had to set `autoModeEnabled` to `false`. The cost was broad: that value ends Auto mode on every model, including for colleagues who relied on it elsewhere.